**TypeScript interfaces and strict mode in the mcp-builder Node guide**

The Node/TypeScript MCP Server Implementation Guide, a reference file of the mcp-builder skill in Anthropic's anthropics/skills repository, ends with a quality checklist for Model Context Protocol (MCP) servers. Two of its TypeScript items concern typing: interfaces are defined for all data structures, and strict TypeScript is enabled in `tsconfig.json`, the project's compiler configuration file. Strict mode is listed a second time among the project configuration items. The guide covers v1 of the TypeScript SDK, `@modelcontextprotocol/sdk`, and is meant only for projects that already depend on v1.